A computer science instructor tells her students that reading each command before approving it keeps them safe. One student admits he just presses yes every time, and she wonders how common that is.

Anthropic published figures on this in August 2026. Users approved 97% of permission prompts in Claude Code, a rejection rate of only 3%. The same users behaved differently with another kind of dialogue: when Claude presented a plan for approval, they rejected 39% of them. Anthropic acknowledged that most permission prompts are likely for safe, routine commands. It still argued that an approval rate that high suggests many users click through reflexively rather than reviewing each command, one of its reasons for making auto mode, a classifier-based check, the default.